A hand-written HTTP call that carries the line below is opting in to one specific beta on Claude Platform.

```
anthropic-beta: managed-agents-2026-04-01
```

That value belongs to Claude Managed Agents, the pre-built agent harness that runs in managed infrastructure and has beta status. Each request to one of its endpoints needs a beta header, and this is the one to send unless the feature being called documents other header instructions. Users of the SDK or the `ant` CLI have it set for them.